Hana upgrades the SDK behind her Model Context Protocol (MCP) server after hearing that an extension she wants has reached its most mature level. She expects the new behavior to switch on by itself, and nothing happens.

This matches SEP-3392 (Extension Lifecycle, created 2026-09-25). MCP extensions stay disabled by default and require explicit opt-in at every stage, whether Experimental, Beta or Stable. A stage tells implementers which changes are allowed, who approves them and what stability to expect. It does not turn an extension on, and SEP-3392 does not change how extensions are negotiated. SDKs also keep the autonomy that SEP-2133 gives them. Hana has to opt in to the extension explicitly in her server, just as she would have while it was Experimental or Beta.